Once a quarter, someone at a semiconductor design house surveys teams about which Claude plugins they have, and the spreadsheet is stale within days. A nightly job on the Plugins API, for Claude Enterprise organizations with an Enterprise Admin API key, can find the plugins that need a security review. It has four steps:

1. List every plugin with `GET /v1/organizations/plugins?limit=100`, paging until `next_page` is `null`.
2. Flag plugins by `reach` (how far a version reaches on members' machines and beyond) and `content_scan` (the scan result).
3. Download flagged versions with `GET /v1/organizations/plugins/{plugin_id}/versions/{served_version_id}/content`.
4. If necessary, take a plugin away from members during review. There is a reversible option for organization-owned plugins and a permanent one.

The `GET` calls accept the `read:plugins` scope. The listing should cover every plugin on every run, because `updated_at` can miss changes.